A review-team lead at a payments company wants to know how often her reviewers disagree with the agent. So far she has been tallying it by hand from terminal output.

The Claude Cookbook's MongoDB Atlas fraud-review example for Claude Managed Agents gets the number from its `audit_events` collection. An override is an event with `event_type == "escalated_to_human"` whose `event_data["human_decision"]` differs from `event_data["recommended_decision"]`. In Python, with `db` as the `pymongo` database and `run_start` captured before the run:

```python
audits = list(db["audit_events"].find({"timestamp": {"$gte": run_start}}, {"_id": 0}))
overrides = [
    a
    for a in audits
    if a["event_type"] == "escalated_to_human"
    and a["event_data"].get("human_decision") != a["event_data"].get("recommended_decision")
]
print(len(overrides))
```

The count is 1 with `AUTO_APPROVE`, the example's unattended mode that flips the verdict on `txn-review-struct`. It's 0 in an interactive run where the reviewer agrees with the agent on every escalation. Both results are expected.